Priya maintains the onboarding notes for a small engineering team. An old note connects Claude Code to the team's hosted analytics service over a streaming endpoint ending in `/sse`, and the vendor now publishes a regular HTTP address as well. She wonders which one new hires should use.

The HTTP address is the right choice. Claude Code reaches outside tools through servers that speak the Model Context Protocol (MCP), and its SSE (Server-Sent Events) transport for remote MCP servers is deprecated. HTTP servers should be used instead wherever they are available, and HTTP is the recommended option for remote MCP servers.

Priya rewrites the note around this command:

```bash
claude mcp add --transport http <name> <url>
```

SSE still matters for services that expose only an SSE endpoint, but her vendor is no longer one of them.